After wiring two Claude products into his monitoring system, Dmitri, a site reliability engineer at a travel company, sees something uneven. The stream from the marketing team's Cowork sessions contains the text people typed, while the stream from developers using Claude Code shows only operational data.

Both are behaving as designed, because OpenTelemetry export, which sends telemetry to an observability stack, has different defaults per surface. Claude Code's telemetry is operational data by default, with a documented opt-in for logging prompts that an engineering team can turn on. Cowork's export includes prompt content by default, and it should be filtered in the collector if the organization's policy requires that. Dmitri checks the policy to decide on a Cowork filter. For a dependable record of conversation content in Claude Enterprise, he relies on the Compliance API rather than either stream.